**Questions and Answers About LlamaParse for Claude**

*What does LlamaParse say about cost and accuracy?*
The Claude marketplace listing for the LlamaParse plugin claims "4x lower token costs and up to 5x higher accuracy" when reading documents. It presents these numbers as helping users reach the Pareto frontier in cost and accuracy, the point at which neither measure can be improved without giving up some of the other. Both figures are the listing's own claims.

*Can it handle handwriting or a bad scan?*
The listing says yes. Handwriting and low-quality scans appear among the document types for which it calls LlamaParse especially helpful, on the grounds that they need specialized processing that goes beyond what general-purpose models provide.

*Is it limited to one document at a time?*
No. LlamaParse can index documents and then search across them using filesystem-style tools, which treat a collection much as one would treat files on a disk.

*Which search operations exist?*
There are four. LlamaParse can locate the relevant files, grep for matches to a pattern, read one file in full, or run hybrid retrieval.

*What is LiteParse?*
LiteParse is an open-source parser from the makers of LlamaParse, and the Claude plugin has a tool for it called `parseWithLiteParse`.

*Would LiteParse suit a scanned archive?*
It would not fit the conditions given for it. According to the listing, LiteParse works well on text-heavy PDFs that have straightforward single-column layouts and contain no scanned pages, charts, or tables to interpret.